`scope` appears in the example `APIKey` object returned by the Retrieve API Key endpoint of Anthropic's Admin API (`GET /v1/organizations/api_keys/{api_key_id}`, Admin API key required). It is a nested object rather than a string. In the sample it has the `type` `workspace` and a `workspace_id` whose value begins with `wrkspc_`:

```json
"scope": {
  "type": "workspace",
  "workspace_id": "wrkspc_01AbCdEfGhJkLmNpQrStUvWx"
}
```